**Q: Which beta headers go out when Terraform manages a Claude Tag Slack channel, and can I add my own for a single resource?**

You can. The `anthropic_beta_claude_tag_slack_channel` resource in the Anthropic Terraform provider has an optional `betas` argument, a list of strings that are sent in the `anthropic-beta` header. They come in addition to two other contributions: `experimental-claude-tag-2026-10-21`, which is always sent, and whatever the provider's own `betas` setting contains.

Changing only this list updates the resource in place, so the channel is not replaced. If the API stops accepting one of the values, correct the list and then run:

```
terraform apply -refresh=false
```